When Claude Opus 5.5 (model ID `claude-opus-5-5`) thinks before it answers, that thinking counts against the same limit as the reply itself. A developer sizing a Claude Messages API request for this model therefore has to leave space for both parts, and not for the answer alone. A reply that runs into the limit stops while still incomplete. The request value that sets this cap on reply length is `max_tokens`, written for example as `max_tokens=1024` in the Anthropic Python SDK.